`onPropertyChange` is a callback in the Zoom Meeting SDK's `IZoomSDKVideoSource` interface, which implements a virtual camera. Through it the SDK delivers a suggested resolution and frame rate based on the network. The values are read from `suggest_cap.width`, `suggest_cap.height` and `suggest_cap.frame`, and the Zoom plugin's Windows example prints them.

```cpp
void onPropertyChange(IList<VideoSourceCapability>* support_cap_list,
                      VideoSourceCapability suggest_cap) override {
    std::cout << "Suggested: " << suggest_cap.width << "x"
              << suggest_cap.height << " @ " << suggest_cap.frame << "fps" << std::endl;
}
```